**Tracing where a Slack channel's model setting was set**

A Claude Tag Slack channel's `model` setting can come from one of several settings levels. The Anthropic Terraform provider (public beta) describes them with six attributes, named `slack_workspace`, `slack_parent_channel`, `slack_grid_channel`, `slack_default`, `slack_channel` and `default`. All six sit inside one read-only object, `items.sources.model`, in the `anthropic_beta_claude_tag_slack_channels` data source. With `include_inherited` set to `true`, `settings` holds what applies in each channel and every member of `sources` names the originating level.

```hcl
data "anthropic_beta_claude_tag_slack_channels" "all" {
  slack_workspace_id = "T0123ABCD"
  include_inherited  = true
}

output "model_levels" {
  value = data.anthropic_beta_claude_tag_slack_channels.all.items[*].sources.model
}
```